Asking Claude what happens over the course of an animated GIF will not yield a description of the motion, because animations are unsupported and everything after the first frame goes unused. This holds for Claude vision on models such as Claude Opus 5.6. The GIF format itself is accepted, along with three others. The full list of supported formats is GIF (`image/gif`), JPEG (`image/jpeg`), PNG (`image/png`) and WebP (`image/webp`).